**Building an internal bug template for agent failures. What's the one field Anthropic will want?** *So far I have timestamp, endpoint and the message text.*

Add `request_id`. Error bodies from Claude Managed Agents endpoints (beta) carry it at the top level of the JSON, next to `type` and `error` rather than nested inside `error`:

```json
{
  "type": "error",
  "error": { "type": "not_found_error", "message": "Description of what went wrong" },
  "request_id": "req_011CRv1W3XQ8XpFikNYG7RnE"
}
```

When you report an issue, include that value. Anthropic uses it to trace the request end-to-end. Make it a line of its own in the template and have reporters copy it exactly from the response of the call that failed.